**The Zoom samples I'm reading say "Virtual Assistant" and sometimes "LiveSDK", but the documentation says "Virtual Agent". Is that mismatch something people already know about?**

It is a known naming difference. The Virtual Agent 5-Minute Runbook in the Zoom plugin, which sits in the `partner-built` folder of Anthropic's anthropics/knowledge-work-plugins repository, covers it in its fifth and final part, called the drift check.

According to the runbook, the docs use the name `Virtual Agent`, while samples use `Virtual Assistant` or `LiveSDK`. The drift check tells you to validate the docs naming against the sample naming, so comparing those names is a standard item when going over a Zoom Virtual Agent integration.